The checkout button on a small bakery's website looks wrong, and the part-time developer who maintains it has three questions. What does the button look like in the browser, what markup sits behind it, and what messages does the page log while it runs?

Kapture Browser Automation, a plugin in the Claude marketplace that lets AI assistants like Claude control a browser through a Chrome DevTools extension, lists a feature for each question. It captures screenshots of pages or of specific elements, so a picture can show only the button. It extracts DOM content, the browser's structured version of the page, and queries elements. It also monitors console logs in real time. The tool list includes `screenshot`, `dom`, `elements`, `elementsFromPoint` and `console_logs`, names that line up with these inspection features.